**Q: What are the limitations of self-hosted sandboxes on Claude Models on Google Cloud (Anthropic managed)? Short list, please.**

Self-hosted sandboxes are in beta on this Anthropic-operated platform, with three restrictions.

1. The worker is yours to write. `ant beta:worker` and the SDK worker helpers aren't supported, so you build it directly against the Environments Work endpoints.
2. Authentication differs. The worker uses Google Cloud credentials, not an environment key.
3. Memory stores are out. Sessions that run in these sandboxes can't use them.

The third is the one to check against your design first, since an agent that depends on a memory store can't have one in a self-hosted sandbox session here. The first two change the worker's code and its credential setup.